Mei is designing a form for a game studio's bug triage tool. One dropdown should offer only people who can actually be given a ticket, and a comment box should suggest names as someone types after an at sign.

Jira Cloud's REST API has separate lookups for these jobs, listed in the `jira-api` skill of Anthropic's anthropics/claude-tag-plugins repository. For the dropdown, `GET /rest/api/3/user/assignable/search` returns users who can be assigned and takes `query` plus either `project` or `issueKey`. If the form covers several projects, `GET /rest/api/3/user/assignable/multiProjectSearch` takes `query` and `projectKeys`.

The comment box uses `GET /rest/api/3/user/picker`, the typeahead for @-mentions, which takes `query`. Should Mei later need a field that offers groups alongside people, `GET /rest/api/3/groupuserpicker` returns both users and groups and also takes `query`.